Counting the blocks in `content` before saving a reply protects a slow job's outcome from going unreported. In async tools on the Claude Messages API, where a call stays open with `status: "running"` until a later result arrives, the response that ends Claude's turn may contain no blocks at all. Storing it and placing the late result behind it is accepted by the API, yet Claude might answer by calling `wait`, the tool for pausing until a result arrives, without reporting anything. This empty response belongs outside `messages`.